An agent that writes its own program to launch many agents in the background and merge what they return is using dynamic workflows, a Claude Managed Agents feature. The same session agent has other ways to get assistance: handing work to subagents and consulting an advisor model. The broader capability that covers delegation to subagents, delegation in workflows and advisor consultation is multiagent orchestration.